The Agent SDK credit announced in June isn't available, and it should not be confused with the monthly API credits on Max, Ultra, and Team plans. The two are different offers. Monthly API credits are claimed into a Claude Console organization, and their coverage includes the Claude API, Claude Managed Agents, and the Claude Agent SDK.